**Writing up an internal approval note. Is Resumable Messages refusal handling generally available, where does it run, and under what terms?**

It's in beta everywhere it's offered, under the header `resumption-2026-10-08`. The platforms are:

- Claude API
- Amazon Bedrock, except in AWS GovCloud
- Amazon Bedrock (bedrock-runtime), through InvokeModel only and not Converse, also excluding AWS GovCloud
- Claude Platform on AWS
- Claude Models on Google Cloud, both Anthropic managed and Google managed
- Microsoft Foundry

As a beta feature, Resumable Messages, including its refusal and fallback handling, is provided under your agreement with Anthropic, such as the Commercial Terms of Service, together with the Beta Services section of the Service Specific Terms.